A tech lead, Omar, is happy to let Claude Code edit and test on its own, but he wants a last look before anything is pushed or proposed for review. So far he has been turning the hands-off mode off near the end of every task.

He can leave auto mode on, the Claude Code mode in which a classifier reviews tool calls in place of routine prompts. The most direct way to add a human checkpoint is `permissions.ask` in his settings:

```json
{
  "permissions": {
    "ask": [
      "Bash(git push *)",
      "Bash(gh pr create *)"
    ]
  }
}
```

These ask rules are evaluated before the classifier, so by default Omar sees a prompt, and the classifier cannot auto-approve a matching action. Auto mode keeps handling everything else. The rules match commands that begin with `git push` or `gh pr create`, so a push written as `git -C <dir> push` isn't checkpointed.